**The Zoom OAuth error `invalid_grant`**

`invalid_grant` is the Zoom OAuth error raised when an authorization code or refresh token has expired or has already been used. The remedy is to restart the OAuth flow or re-authenticate. The authentication-flows guide in the partner-built Zoom plugin for Claude shows an example that catches the error during a token refresh, where it means the refresh token was revoked or expired, and sends the user back through OAuth:

```javascript
try {
  const token = await refreshAccessToken(refreshToken);
} catch (error) {
  if (error.response?.data?.error === 'invalid_grant') {
    // Refresh token revoked or expired — re-authenticate
    redirectToOAuthFlow();
  }
}
```